No special model has to be chosen to get tool arguments that match a JSON Schema. A request to `/v1/messages`, the Messages API endpoint, can ask for schema-conforming tool inputs on all Claude models, and the capability is eligible for HIPAA readiness as long as the JSON schema definitions contain no protected health information (PHI). The Claude Platform feature that provides this is called strict tool use, and a developer switches it on per tool with `strict: true`.